**Encryption keys** exists in two places, one per product, and it's where you add a customer-managed encryption key (CMEK) from AWS KMS. For Claude Platform, it is a section of the Data retention page in the Claude Console: https://platform.claude.com/data-controls/retention#encryption-keys. For Claude Enterprise, it sits in claude.ai, on the **Data and privacy** page under **Organization settings**: https://claude.ai/admin-settings/data-privacy-controls. Adding a key on Claude Enterprise can't be undone.